An agency built a subtitle-timing agent for a film festival and left its own Claude API key in a sandbox script. The festival's developer plans to paste in a festival key and close the ticket.

On Claude Managed Agents (beta), that swap isn't a fix. When code in a `limited` cloud sandbox calls the Claude API with an API key or access token from the session's organization (the one running the session), the agent's tool settings, approvals and budget don't apply to the call. The call itself has to leave the sandbox. Two groups belong on the list to move, even while they still succeed: calls that use another organization's key, such as the agency's, and calls that fail with a key from any organization. If the agent needs the result mid-session, a narrow custom tool that the festival's application runs can make the call.